Three tool names, `check_service_availability`, `generate_deep_link` and `list_supported_services`, make up the tool list of an MCP connector that helps users find and book local Taskrabbit services through Claude. All three belong to the connector that the Claude marketplace lists as Taskrabbit Booking Assistance, at claude.com/marketplace/plugins/taskrabbit.